**I assume that if I ask Claude to buy a share through the Scalable Capital plugin, the trade still needs my sign-off on my phone. Is that right?**

Yes. With the Scalable Capital plugin for Claude, an order passes through two approvals from you. The plugin first lets you prepare a supported buy or sell order, presenting a complete preview together with the acknowledgements that the order requires. You then confirm that order in the chat, and you also approve it in the Scalable App on your phone. Both steps apply to each order individually. The listing refers specifically to "supported" buy and sell orders.